**`await asyncio.sleep(1)` in the Managed Agents reconnect loop (Python)**

`await asyncio.sleep(1)` is the pause before each new connection in the Python reference tool loop for Claude Managed Agents (beta; Python 3.11+, `anthropic` 2.19.0+). It follows a stream that ended with the turn unfinished, and also a retryable `APIError`: 408, 409, 429, 5xx, a missing status, or status 200 from an error event inside the stream. Other 4xx errors are raised. On finishing, the loop cancels the tasks left in its `asyncio.TaskGroup`.

```python
    if 400 <= status < 500 and status not in (408, 409, 429):
        raise
    print(f"Stream failed, reconnecting: {error}")
await asyncio.sleep(1)
```